Ledger Reconciliation, a TRES Finance report, has five uses in the catalog of the tres-report-advisor skill (TRES Finance plugin for Claude Code): month-end close sign-off through the pass/fail result on the Summary tab, on-chain vs. book discrepancies through the Historical tabs, roll-forward validation, a full-package auditor deliverable, and slippage investigation. The catalog relates it to three other reports. Asset Roll Forward is a simpler quantity check, Cost Basis Roll Forward is the cost basis version, and Asset Balances Archives supplies point-in-time snapshots.